**Q: How do I make Claude Code stop touching my pull request after `/ship`? Immediately, ideally.**

Go to the session that runs the watch, meaning Claude's ongoing work on the pull request, and type this at the Claude Code prompt:

```text
/ship stop
```

The command isn't always instant. If Claude is working when you type it, the watch ends only when the current turn does. Any commit that Claude pushes or comment that it posts during the rest of that turn still reaches the pull request. When you need that turn halted as well, press `Esc`. Make sure that you're in the right session, because `/ship stop` has to be typed in the one where the watch is running.